Ralph Loop, the Claude Code plugin that feeds Claude the same prompt repeatedly until a task is complete, suits four kinds of work according to its help command. Ralph is listed as good for well-defined tasks with clear success criteria, for tasks requiring iteration and refinement, for iterative development with self-correction, and for greenfield projects.